Using the Claude API or Claude Code on an Enterprise plan does not by itself stop Anthropic from storing inputs and outputs. Anthropic has a default way of handling data retention, and the arrangement in which inputs and outputs are not stored (apart from legal compliance and combating misuse or harm) is a distinct thing, called zero data retention or ZDR. Some customers of those products have it, subject to Anthropic's approval, so it should not be treated as the default.